**Decision guide: should you take "AI Fluency for pK–12 educators" on Claude Academy?**

*Do you work in pK–12 education?* The course is meant for pK–12 educators and staff. It teaches practical AI collaboration through the 4D Framework (Delegation, Description, Discernment and Diligence), with the aim of supporting student learning while you stay true to your mission and values. If that describes your role and your goal, the course fits.

*How much time can you give it?* Plan for about 3 hours. The course includes 1 quiz, and you earn a completion badge at the end.

*How deeply do you want to understand the foundations?* The course covers foundational AI Fluency concepts only lightly. If a light treatment is enough, you can begin directly. If you want deeper understanding, you may wish to complete two other courses first: "AI Fluency: Framework & Foundations" and "AI Capabilities and Limitations". They are suggested as preparation for the educator-focused curriculum.

*Which AI tool do you have?* Access to an AI tool is recommended so that you can practice hands-on. The examples in the course use Claude.ai, but any AI tool will work, so a teacher who already uses a different assistant can practice with that one.

A pK–12 teacher with roughly 3 free hours and an AI tool at hand can start right away. A colleague who wants more grounding in the framework, or in what AI can and cannot do, can take the two suggested courses and then begin this one.